Jonas maintains a dashboard where each question a sales rep sends to Claude shows a "pending" badge. He clears badges by counting: first answer clears the first question, second answer the second. The count drifts whenever a rep fires off two questions in a row and Claude covers both in one reply.

His app uses streaming input in the TypeScript Agent SDK, where messages sent during a response can share that response, so counting is unreliable. The SDK offers a direct link instead. He sets a `uuid` on each `SDKUserMessage` that his prompt generator yields to `query()`. Claude ends every response with a result message, and he reads that result's `user_message_uuids` field to see which of his messages the response answered. The badges for those IDs are the ones to clear.